**Same name, same model, same prompt: will `ant apply` match my existing agent?**

*I copied every setting from an agent I built by hand into `agents/support.md`. Surely it recognizes it?*

No matching takes place. `ant apply` in the `ant` CLI manages only the resources recorded in its lockfile, `claude-lock.json`, and it can't adopt one made in the Claude Console or with `ant beta:agents create`. Applying your file creates a second agent beside the original, however closely the two agree.

If the original was built in the Console, download it there with **Export as code** instead of copying settings. That download contains its own `claude-lock.json`, so running `ant apply` on it updates the resources you built in the Console.